How complete a ranking of a plant's assets can be depends on the maintenance history available across the whole asset base, since one machine's records are not enough. Partial coverage allows only the covered assets to be ranked, with the rest listed and never presented as clean. A full ranking is possible from live history for every asset, or from an export as long as its freshness is stated. These rules govern the bad actor ranking, the batch mode of the breakdown-diagnosis skill in the Claude for Manufacturing plugin.